A support ticket that says only "we call Claude through Google Cloud" leaves a key question open, since Google Cloud offers Claude in two forms. Google runs one of them on Vertex AI as part of Google Cloud's Agent Platform, under the name Claude Models on Google Cloud (Google managed). Anthropic runs the other, called Claude Models on Google Cloud (Anthropic managed). The shorter phrase "Claude Models on Google Cloud" applies to either, so unless the code or configuration reveals the answer, the person who filed the ticket has to be asked.